# Troubleshooting seat tier assignment in Claude for Government

In Claude for Government, a *seat tier* determines which Claude models a user can use and how much. Organization owners assign one with the **Seat tier** dropdown on the user's card on the **Users** page. The same dropdown can send a user back to **Unassigned**.

**A tier shows "(at capacity)" and can't be picked.**
No seats are left on that tier, which is why the option is blocked.

**A tier appears under "No seats in this organization".**
It stays unselectable until the organization is given seats on that tier.

**An Owner can't change the tier of a particular person.**
Look at that person's role. Owners may not change the seat tier of a Primary Owner. A Primary Owner can make that change, and so can a tenant administrator, unless the organization manages its own billing account.

**The user ended up back on a different tier after a manual change.**
One of the user's directory groups is probably mapped to that other tier, and the mapping returns the user to it. Edit the mapping or the user's group membership first, and then change the tier.

**A provisioned user who was set to Unassigned has a tier again, or their role changed.**
For users that the directory provisions, provisioning can overwrite what an owner set on the Users page. That applies to roles and to seat tiers, and **Unassigned** is not exempt.

**An unassigned user can still open the admin portal.**
This is expected. Unassigned removes model access only; the account and any admin access that the person had remain in place.